John Albert, a business development rep at Anthropic, said in his August 7, 2026 article that he works upwards of a hundred accounts at any given time. He covers them with a Claude skill that runs overnight as a scheduled task and prospects across his entire book, looking at who the team is in touch with, how the account uses Claude today, and what signals are relevant. In the morning he opens Claude to a brief, a score, and an outbound play for each account.